The prototype works, and an engineering manager at a retailer asks what remains before real traffic touches it.

Her team used the Claude Tag Custom Gateway sample (GitHub repository anthropics/claude-tag-wif-gateway-sample), which is unmaintained sample code and not a supported product. Its README sets a minimum before production: terminate TLS in front of the gateway, add rate limiting, ship the authorization log somewhere searchable, set the key age limit (`MAX_KEY_AGE_SECONDS`, how long fetched signing keys stay trusted) to suit the team's risk, pin the container base image by digest, consider hash-pinned dependency installs, and run their own security review.

Dependencies are pinned exactly in `requirements.txt`. For hash-pinned installs, `requirements.lock.txt` pins the full dependency tree with hashes:

```bash
pip install --require-hashes -r requirements.lock.txt
```